Tomasz looks after two websites: the online shop of his family's bicycle business and a personal blog about touring routes. He is uneasy about an AI agent altering the shop without his seeing each edit, yet on the blog he would find constant confirmations tiresome.

The WordPress plugin for Claude leaves that decision with the user. Its Claude marketplace listing says "You stay in control" and describes two choices. The first is scope: the user chooses what the agent, meaning the AI acting on the site, can do on each site. The second is approval: the user chooses whether it asks before every change or goes ahead on its own. Tomasz can therefore give the agent a narrower set of abilities on the shop than on the blog, and decide whether changes wait for his answer.